Executing SQL, running DSL-based queries and doing structured asset search against an Atlan data catalog from Claude Code all depend on one condition: tenant feature flags. Each of these tasks has its own tool, and the three tools are available only through those flags rather than by default. They account for 3 of the 15 MCP tools in the Atlan plugin for Claude Code.